**Q: Our admin blocked the newest Opus. I remember `/model opus` failing in that situation even with an older Opus allowed. Still true?**

That was the behavior before Claude Code v2.1.205, when a family alias was substituted or rejected based on its newest version alone. Claude Code now treats the aliases `opus`, `sonnet`, `haiku`, and `fable` as requests for a model family, not for that family's newest version.

On the Anthropic API and on Claude Platform on AWS, a restricted alias resolves to the newest version of the family that your organization's settings permit, and the substitution notice names that version. Claude Code rejects `/model <alias>` only when every version in the family is restricted.